The SDK facade layer is one of four layers in the architecture that the Zoom plugin describes for Android apps using the Zoom Meeting SDK. It consists of the `mobilertc.aar` interfaces and controllers. The other three layers are the app UI layer, the meeting orchestration layer and the backend signing service. The plugin itself is a partner-built Claude plugin in Anthropic's knowledge-work-plugins GitHub repository.